**Glossary: Terms for Claude Requests on Vertex AI**

These terms come up when building a chat application on Claude through Google Cloud's Vertex AI.

**Request lifecycle.** The path from a user's input to the reply on screen, completed in seconds. Its five steps are Request to Server, Request to Vertex, Model Processing, Response to Server and Response to Client. Familiarity with the sequence makes systems easier to design and problems easier to debug.

**"User" message.** The container for the text that a person typed. During Request to Vertex, the developer's server puts this message into a list of messages and sends the list to the API.

**Token.** One of the smaller chunks into which Claude divides input text. Whole words, parts of words, spaces and symbols can all be tokens. The step that produces them is called tokenization and is part of Model Processing.

**Embedding.** A long list of numbers made from a token. It captures all the possible meanings of the word and works like a number-based definition.

**Contextualization.** The adjustment of each embedding based on the embeddings around it. Words often have several meanings: "quantum" may point to physics, to computing or to something very small. Contextualization brings forward the meaning that best fits the neighboring words.

**"Assistant" message.** The container for the text that Claude generated. It arrives at the developer's server during Response to Server, and the server passes the text to the web or mobile app during Response to Client.